An electrician named Sofia knows three towns inside out and drives to five more only occasionally. She is unsure which of the eight deserve a page of their own on her website.

Anthropic's small-business plugin offers a test in the content rewrite guide of its seo-ai-visibility skill. A location page earns its existence with something true and specific to that place. The guide lists what counts: the buildings served there, the response time from the shop, a local job, or a permit or code particular to the town. If there is nothing specific to say about a town, it should be listed on the main service-area page instead, which the guide calls a better outcome than a thin page.

Sofia can write pages for the three towns where she has such details and list the other five on her service-area page.